The `claims` object inside an Anthropic federation rule's `match` block should list both `sub` and `email` when the workload runs on Google Cloud and federates to the Claude API. `email` is the Google service account's human-readable address, and `sub` is its opaque numeric unique ID. Matching one alone is not the recommended setup.

```json
"match": {
  "audience": "https://api.anthropic.com",
  "claims": {
    "sub": "104892101234567890123",
    "email": "inference-worker@my-project.iam.gserviceaccount.com"
  }
}
```